**A colleague told me Markifact's GA4 Audit plugin just gives a pass or fail on a dozen or so items. Correct?**

No, that description is off on both the count and the scale. The Claude plugin marketplace listing for GA4 Audit by Markifact says the plugin runs 58 checks on a Google Analytics 4 (GA4) property, which is far more than a dozen. The scoring also has three possible results rather than two: Pass, Evaluate or Fail. Markifact's plugin applies that scale check by check, so each of the 58 items receives its own score from those three. Your colleague's version leaves out Evaluate, which the listing names alongside Pass and Fail.